**Q: Booted an iOS simulator myself, attached it in Claude Code Desktop, still running hours later. How do I kill it?**

A: Devices you boot outside Claude Code Desktop, such as in Apple's Simulator app or in Device Hub, aren't shut down automatically. To stop the attached device right away, click the device's name at the top of the iOS Simulator pane and select the **Shut down** item, for example **Shut down iPhone 17**.

The pane, which shows your app in Apple's iOS Simulator next to the conversation, is a macOS public beta on Pro, Max, Ultra, Team, and Enterprise plans. It isn't offered with third-party providers or in Enterprise organizations with a HIPAA configuration enabled.